An engineer at a finance software company has loaded his plugin in Claude Code. He wants to know whether Claude will pick up the skill when a colleague simply talks about their spending in ordinary words.

The way to try a plugin's skill in Claude Code is to describe one of the situations named in its `description` line, because Claude decides when to load the skill from that line. A skill is a `SKILL.md` file telling Claude when and how to do a task, and his begins like this:

```markdown
---
name: file-expense
description: File an expense report. Use when the user mentions a receipt, reimbursement, or expense, or asks to submit spending for approval.
---
```

So he types something like "I have a taxi receipt I want reimbursed." That message matches a situation the description names.